403 Forbidden on the Claude API, typed `permission_error`, traces back to one of three causes:

1. The organization or workspace that owns the credential isn't allowed to perform the operation.
2. An access requirement, for instance a region restriction or identity verification, blocked a request for a model that the organization can otherwise use.
3. In rare cases, the model server denied a request that had already passed the API's access check.

The status is not retryable.